**How to write one claim entry under the Clinical Trial Forecast extraction prompt**

The Clinical Trial Forecast skill (anthropics/life-sciences repository) produces a forecast report on a clinical trial, and its claim-extraction prompt has Claude write one entry per checkable claim in that report. These steps follow the prompt's requirements.

1. Copy the claim into `claim` word for word. The prompt says, "Do not paraphrase."
2. Put the surrounding 1-2 sentences in `context`, and record the section name and the kind of claim.
3. Identify confidential content. Anything that comes only from the person's request in `question.md`, or from the background they supplied in `intake/`, is confidential. That covers a bar, a threshold, a definition of success or any other figure the request set.
4. Write `public_claim` and `public_context`. The claim checkers work from public sources and never see the report, so these two fields restate the same checkable assertions in a form that stands alone. Leave out what step 3 identified, so that nothing confidential leaves the project.
5. Keep public details intact in the restatement. The trial, the drug and every public fact retain their names and numbers exactly.
6. Decide on `sponsor_only`. Set it to true if the claim's substance rests only on the person's request or supplied background, or if the claim is purely the forecast's own judgement with nothing public to check.